# Tunnels and Tunnel Certificates Compared: Deprecated MCP Tunnels Paths in the Claude API

The organization MCP Tunnels endpoints of the Claude API address two kinds of resource through parallel paths: tunnels, and the certificates nested under a tunnel. In the paths, `{tunnel_id}` stands for a tunnel's identifier and `{certificate_id}` for a certificate's identifier. Each endpoint described here is deprecated.

**Listing.** Both list operations use GET on a collection path. List Tunnels needs no identifier, while List Tunnel Certificates needs the tunnel's.

```
GET /v1/organizations/tunnels
GET /v1/organizations/tunnels/{tunnel_id}/certificates
```

**Getting one item.** Get Tunnel appends one identifier to the tunnels path. Get Tunnel Certificate carries two, the tunnel's first and the certificate's last. The method is GET in both cases.

```
GET /v1/organizations/tunnels/{tunnel_id}
GET /v1/organizations/tunnels/{tunnel_id}/certificates/{certificate_id}
```

**Archiving.** Archive Tunnel and Archive Tunnel Certificate follow one pattern: take the path of the single item, add `/archive`, and send a POST.

```
POST /v1/organizations/tunnels/{tunnel_id}/archive
POST /v1/organizations/tunnels/{tunnel_id}/certificates/{certificate_id}/archive
```

**Creating a certificate.** Create Tunnel Certificate has the same path as List Tunnel Certificates, so the HTTP method alone separates the two. POST selects the create operation and GET selects the list operation.

```
POST /v1/organizations/tunnels/{tunnel_id}/certificates
```

The main structural difference is depth. A tunnel sits directly under `/v1/organizations/tunnels`, whereas every certificate path passes through a tunnel identifier and then the `certificates` segment.